**The `/rename` command in Claude Code: two February 2026 changes**

`/rename` changed twice in February 2026. Claude Code 2.1.41 (February 13, 2026) improved it so that calling it without arguments auto-generated a session name from the conversation context. Claude Code 2.1.47 (February 18, 2026) then made the command update the terminal tab title by default. The argument-free form is simply:

```
/rename
```